**Environments Work endpoints on Google Cloud**

The Environments Work endpoints are what your own worker calls directly when you run self-hosted sandboxes for Claude Managed Agents (beta) on Claude Models on Google Cloud (Anthropic managed). There you write the worker, the process that executes tool calls, instead of running a prebuilt one, and it authenticates with Google Cloud credentials. Skip generating an environment key and installing the `ant` CLI on the worker host; give the worker the environment ID. Your own machine still needs the `ant` CLI or an SDK.